MCP tunnels (Claude Platform, research preview), which reach private Model Context Protocol servers, support twenty models:

- **Fable:** `claude-fable-5-2`, `claude-fable-5-1`, `claude-fable-5`
- **Mythos:** `claude-mythos-5-2`, `claude-mythos-5-1`, `claude-mythos-5`, `claude-mythos-preview`
- **Opus:** `claude-opus-5-6`, `claude-opus-5-5`, `claude-opus-5`, `claude-opus-4-8`, `claude-opus-4-7`, `claude-opus-4-6`, `claude-opus-4-5-20251101`
- **Sonnet:** `claude-sonnet-5-6`, `claude-sonnet-5-5`, `claude-sonnet-5`, `claude-sonnet-4-6`
- **Haiku:** `claude-haiku-5-5`, `claude-haiku-4-5-20251001`